**A failure was noted, but the block survived**

Some Claude API responses report that a replayed `thinking` block failed the check for unchanged earlier history while removing nothing. This occurs when only the preserved-thinking beta header is sent and the request does not error. Results of this kind locate history edits in live traffic; treating them as an enforcement test is a mistake. To learn the cost of enforcement, set `block_binding.prefix_mismatch_behavior`, taking care over the spelling, as no other name is documented. The record described here is `thinking_mismatch_allowed`.